**How do I show which employee at a customer company made a Claude API request?**

*Each company has one user profile. Should I write the person's ID into the profile's `metadata`?*

That's a different `metadata`. The company's user profile represents the company as a whole, not the individual behind a request. When a request comes from one person you can identify, you can also set `metadata.user_id` on the Messages request to an identifier for that person. This field lives in the request's own `metadata` object, separate from the `metadata` field on the user profile. Setting it is optional, and you still send the company's `uprof_` ID with the request.